A museum's web developer, Tomás, wants visitors to ask Claude questions about photographs in the collection. He has the pictures on his server and needs to know the steps for getting one to Claude without putting the image bytes in each message.

The Files API of the Anthropic API handles this in three steps. First, he uploads the file with a separate API call; images, PDFs, text and other files can be uploaded this way. Second, he receives a file metadata object that contains a unique file ID. Third, he references that file ID in future messages instead of including the raw file data. For a photograph, the file ID goes in an image block, which he sends together with a question such as "What do you see in this image?"